`kubectl -n cma get sandboxes,pods,pvc` tells you when old sandboxes are gone while you enable the egress gateway of self-hosted Claude Managed Agents on Kubernetes. Repeat it until it finds nothing. Sandboxes from before the change can't start their workers, so remove them unless no sessions have run. Copy needed files first: every session's `/workspace` files, finished sessions included, are permanently deleted.

```bash
kubectl -n cma scale deployment cma-dispatcher --replicas=0
kubectl -n cma delete sandboxwarmpools --all
kubectl -n cma delete sandboxclaims --all
```

On Google Kubernetes Engine (GKE), also run `kubectl -n cma delete sandboxes --all`. The later `helm upgrade` for the sandboxes' side starts the dispatcher again.